An events company is planning an agent that works through venue floor plans and catering menus, all of them PDFs. The team has settled on Claude's Managed Agents but not on a platform, and the lead engineer asks where the agent will be able to read those files.

PDF support through Managed Agents is listed as available, for all models, on four platforms:

- Claude API
- Claude Platform on AWS
- Claude Models on Google Cloud (Anthropic managed)
- Amazon Bedrock, with base64 sources only

The Bedrock condition means that each floor plan has to be supplied as base64-encoded data. The feature is always on in Managed Agents, so nothing has to be enabled. On Amazon Bedrock (bedrock-runtime), Claude Models on Google Cloud (Google managed) and Microsoft Foundry, PDF support is listed for the Messages API, with no Managed Agents entry.